**`archived_at` on a federation issuer**

`archived_at` is a read-only String on each item returned by `anthropic_federation_issuers`, the data source in the Anthropic Terraform provider that lists federation issuers. Its presence has a direct consequence: if `archived_at` is set, all rules referencing that issuer reject token exchange. The effect covers every rule that references the issuer, not a subset of them.